Copying one working line and changing only the method name seemed a quick way to finish the admin helpers for an aquarium-care chatbot. The developer's listing call starts with the store ID, so she put the store ID first everywhere. The chatbot uses a Claude Managed Agents memory store (public beta), a persistent collection of text files called memories, each with immutable versions.

The Python SDK orders these arguments in two ways. `memory_versions.list` takes the store ID as its first positional argument. `memory_versions.retrieve`, `memory_versions.redact` and `memories.delete` take the version or memory ID first, and the store goes in the `memory_store_id=` keyword.

```python
client.beta.memory_stores.memory_versions.list(store.id, memory_id=mem.id)

client.beta.memory_stores.memory_versions.retrieve(version_id, memory_store_id=store.id)
client.beta.memory_stores.memory_versions.redact(version_id, memory_store_id=store.id)
client.beta.memory_stores.memories.delete(mem.id, memory_store_id=store.id)
```

The SDK sets the `agent-memory-2026-07-22` beta header on all four calls.